**Inspecting a request body before deciding in Sandbox Runtime's proxy**

A decider behind Anthropic Sandbox Runtime's proxy can ask to see a request's content, once per request; asking twice violates the protocol. It states a ceiling, `max`, anywhere from 1 byte to 32 MiB, and receives a `body` frame whose `data` is base64:

```json
{ "t": "body", "id": 7, "data": "<base64>", "cut": true }
```

The `cut` field signals that the body exceeded the ceiling. After that frame, the final answer is allow or deny. During the read itself, a deny is the only message the decider may use on that request. The verdict that starts this exchange in `srt-proxy` is `need_body`.